A backend engineer at a delivery startup wonders how an incident-handling agent would actually see his error rates, and whether it could connect to the paging and wiki products his team uses.

The Site Reliability Agent recipe (03) in the `claude_agent_sdk` folder of the Claude Cookbooks answers both questions. The agent works through a Model Context Protocol (MCP) tool server, run as a JSON-RPC subprocess, that offers 12+ tools for metrics, infrastructure, diagnostics and documentation. For monitoring data it integrates with Prometheus, using PromQL queries for error rates, latency and DB connection monitoring.

PagerDuty and Confluence come in as production extensions. Both integrations are optional, and the recipe adds them through conditional MCP tool registration. He can study the design in `03_The_site_reliability_agent.ipynb` and in the companion directory `site_reliability_agent/`.